**Q: We have to create Zoom meetings in bulk from a queue. What happens to each job in the Zoom plugin's example worker, including when things fail?**

In the Zoom plugin's distributed meeting fallback reference (anthropics/knowledge-work-plugins), `runCreateWorker(queue, deps, concurrency = 8)` receives batches of `concurrency` jobs and processes each batch in parallel. Every job follows this path:

```ts
if (!deps.breaker.canCall()) {
  await queue.retryLater(job, 30_000);
  return;
}

try {
  await deps.limiter.take();
  await deps.createMeeting(job);
  deps.breaker.recordSuccess();
  await queue.ack(job);
} catch (e: any) {
  deps.breaker.recordFailure();
  const delay = backoff(job.attempts, 500, 60_000);
  await queue.retryLater({ ...job, attempts: job.attempts + 1 }, delay);
}
```

An open circuit breaker, which blocks calls after repeated failures, requeues the job for 30,000 ms later. Otherwise the worker takes a rate-limiter token, creates the meeting, records success and acknowledges the job. A failure is recorded on the breaker, and the job is requeued with `attempts + 1` after exponential backoff with jitter, using a 500 ms base and a 60,000 ms cap on the exponential part.